**A setup template copied from Bedrock misses a step**

A consultancy creates a separate AWS account for each client's product-description writer, using a checklist from its Amazon Bedrock days. The newest client is the first on Claude Platform on AWS, and not one request succeeds there. Each fails with a federation error.

The checklist lacks a step that Bedrock never required. Outbound web identity federation has to be enabled for an AWS account before its first Claude Platform on AWS request. The platform's gateway obtains a token from AWS STS and forwards it to Anthropic, and every request fails until the account has federation enabled.

The step is done once per account, not per request. Because this consultancy opens a new account for each client, the step belongs in the checklist for every account that hasn't used Claude Platform on AWS before.